**Am I right that in tres-tx-story diagrams red is money going out, green is money coming in and orange is gas? And what hex values are they?**

That's right. The TRES Finance plugin's tres-tx-story skill colors each arrow and its label by type: outflows use red `#dc2626`, inflows use green `#16a34a`, and gas uses orange `#ea580c`.

The nodes have their own fill and stroke pairs. The sending internal wallet has fill `#EAF3DE` with stroke `#639922`. The receiving internal wallet has fill `#dcfce7` with stroke `#16a34a`, the same green as inflow arrows. The smart contract has fill `#EEEDFE` with stroke `#7F77DD`.